The Valuecase App listing on the Claude marketplace states that Claude gets full context on the user's spaces, meaning the digital sales rooms and onboarding spaces in their Valuecase workspace. The listing names what this context makes possible: the user can review engagement, check progress and keep customer-facing workflows moving, all from one place.